**Q: Self-hosted Claude Code: what do we actually deploy?**

A set of runners. In Claude Code self-hosted environments, which Anthropic announced in public beta on August 6, 2026 for running sessions on an organization's own infrastructure, a runner is a long-lived process that picks up sessions and starts a Claude Code process for each session. The organization deploys these runners itself, and they come in two modes, fixed and on-demand. One runner can serve more than one session, with each session running in its own checkout. Anthropic also expects the organization's team to build and maintain the runner image and to update the runners.